**Relaying Claude Code OTLP data through the gateway**

Claude apps gateway can hand OpenTelemetry exporter settings to the Claude Code clients connected to it and then pass their OTLP traffic, unchanged, to one or more destinations, acting as an authenticated relay. Unless extra `telemetry` options are configured, a destination will see metrics but no logs or traces. Two gateway settings have to be present together for the relay to operate: `listen.public_url` and `telemetry.forward_to`, which holds the destination list.